**Restarting open apps after a Claude Desktop on 3P version install**

Restarting open apps is the step that follows installing a new version of Claude Desktop on third-party (3P), the standard Claude Desktop application with a managed configuration that activates third-party inference mode. Any Claude Desktop app that is open when the new version is installed should be restarted afterward. A dedicated guide covers this restart, alongside the guide for managing updates, which includes Macs with standard user accounts.